**How Start again works in Resumable Messages**

Start again restarts an unfinished turn in Resumable Messages, the Claude Platform beta, when no usable resumption token is available. It has three parts:

1. Leave the resumption token off the request.
2. Leave out the content blocks of that turn.
3. Take the turn's output off your display.

It is also the path to take, after shortening the conversation, when the context window is full.